A developer of a publishing CMS notices that her Claude agent sometimes announces a tool call and then appears to hang. Her PHP loop prints events but never sends anything back.

Her agent in Claude Managed Agents (beta) uses the `auto` permission policy. Under `auto`, a tool call can pause for the developer's approval, and the application's loop over the session's event stream is what answers it. A paused call arrives as an `agent.tool_use` or `agent.mcp_tool_use` event whose `evaluatedPermission` is `ask`. The PHP SDK (1.0.0 or later) loop can detect it like this, where `$stream` comes from `$client->beta->sessions->events->streamStream()`:

```php
foreach ($stream as $event) {
    if (in_array($event->type, ['agent.tool_use', 'agent.mcp_tool_use'], true)
        && $event->evaluatedPermission === 'ask') {
        // Paused: send the decision to the session here
    }
}
```

At that point she sends `allow` or `deny` through `$client->beta->sessions->events->send()`. An editor watching the run makes that decision.